**Spotting history edits in production without dropping blocks**

To learn where a harness alters conversation history while leaving `thinking` blocks in place, send only the preserved-thinking beta header to the Claude API:

```
anthropic-beta: thinking-binding-controls-2026-08-01
```

With no `prefix_mismatch_behavior` in the body, a request that returns without an error keeps its blocks and logs each prefix-check failure. Such a run must not be read as an enforcement test, which needs `prefix_mismatch_behavior` set. The label on these logged, unenforced failures is `thinking_mismatch_allowed`.